Losing the original working folder changes how you repair Anthropic's access to a customer-owned Amazon S3 bucket in the Enterprise Frontier Safeguards (EFS) beta: without it, go to your Anthropic account team immediately. With the folder in hand, the IAM roles come back by repeating the earlier deployment from that location, using an identical region and identical values. The thing to rerun is the apply command written at the top of the bucket's Terraform file.